**Q: For a company-wide Zoom app rollout with Claude's Zoom plugin, zoom-rest-api is the required starting point, right?**

No, it comes second and is optional. The Zoom plugin, a partner-built Claude plugin in Anthropic's `knowledge-work-plugins` repository, has a guide called "Enterprise App Deployment (Account-Wide Install / Approval)" that lists two skills in order.

1. `zoom-general` comes first. Its purpose is to understand how deployment and approval work in the Zoom Marketplace.
2. `zoom-rest-api` comes second and is marked optional. It is for automating admin tasks, and only where that automation is supported.

Start with `zoom-general` for the Marketplace concepts, and bring in `zoom-rest-api` afterward if there is supported admin work to automate.